If the operating system's account broker is absent, or if it fails during a Claude Desktop sign-in, the sign-in can carry on in the browser. Administrators gained this choice on 2026-12-15 with v19.28495.1. It came as a new option on both of the managed settings `inferenceIdpOidc` and `inferenceGatewayOidc`, and the option is called `browserFallback`.